**Comparing the overview, zoom and breakdown in claude-tag-oncall's time chart**

The time chart in Anthropic's claude-tag-oncall plugin (`references/charts.md`) explains one subject's elapsed time using three kinds of chart. A lane is one layer role, such as caller or worker. A bucket is a category of time, such as working or waiting on infra.

| | Overview (chart 1) | Zoom | "Where the time went" (last chart) |
|---|---|---|---|
| Form | One swimlane per lane, outermost first, on a shared absolute-time x-axis | Cropped lanes above a waterfall of steps | One bar partitioning the window, summing to ~100% |
| Marks | "As of" marker at the right edge; on-chart legend | Label on a gap that is the range's largest or at least 5% of it | A percentage on every segment |
| Caption | Lane names and each colour's meaning | Zoomed range, largest main-chain gap, what the subject was waiting on | Every bucket's share, including the 0% buckets, which are not drawn |

Parallel work is handled so that it does not distort either measurement. A zoom measures gaps only along the main chain, from a step's end to the next start under the same parent, so parallel steps are rows that never create a gap. The breakdown puts fan-out child jobs in a separate bar underneath and never adds them to the main one. It draws unaccounted time instead of hiding it, and the verdict has to be entailed by it.

One colour rule covers all three. Normal is grey, and colour is reserved for problems, with a distinct hue per problem kind, never shades of one hue, and three hues at most. A problem gap uses its hue as a hatched span, never a solid bar, so waiting cannot pass for work. The overview's legend is a specified exception: by default, series are labelled at their line ends.